**Q: Our Enterprise Admin Console developers authenticate Claude Code with `ANTHROPIC_API_KEY`. I figured I'd lock things down with `forceLoginOrgUUID`. Is that the right key?**

Not for that setup. `forceLoginOrgUUID` and `forceLoginMethod` block `ANTHROPIC_API_KEY`, `ANTHROPIC_AUTH_TOKEN`, and `apiKeyHelper` credentials. When developers in your organizations use any of those three, set the managed key `allowedAdminConsoleOrgUUIDs` and remove both force-login keys.

`allowedAdminConsoleOrgUUIDs` requires Claude Code v2.1.336 or later and lists the Enterprise Admin Console organizations whose settings a managed machine accepts. Leaving `forceLoginOrgUUID` in the same source has a second cost: Claude Code then ignores `allowedAdminConsoleOrgUUIDs` there. Bear in mind that the key puts no limit on claude.ai or Claude Console logins.